Deciding how far a Claude API prompt cache should reach determines where a Rust program places its setting. To mark one chosen block, say a long system prompt, the beta Rust SDK takes `TextBlockParam::new(long_system_prompt).cache_control(CacheControl::ephemeral())`. To cover the request through its last cacheable block, the setting moves to the params:

```rust
use anthropic::types::messages::CacheControl;

let message = client
    .messages()
    .create(params.cache_control(CacheControl::ephemeral()))
    .await?;
```

In either position the setter is named `cache_control`.